A developer builds a language-tutoring app in which students chat with a character called Pip. Pip's replies come from the Claude API, but the app never shows the name Claude. The developer assumes that Anthropic treats the students' messages as something separate from the company's own usage.

By default, Anthropic ties each Claude API request to the organization that makes the call. The students are what Anthropic calls "end customers": customers who use Claude through a company's product or platform. Their requests arrive under the tutoring company's organization too, and hiding the name Claude doesn't change that.

To let Anthropic tell one student's traffic from another's, the developer can use user profiles. The developer creates a user profile for each end customer and sends that profile's ID with every request made for that person.